Threshold compaction, a beta feature in which the Claude API summarizes older context at a token threshold, supports fourteen models outside the 4 series:

- Fable: `claude-fable-5`, `claude-fable-5-1`, `claude-fable-5-2`
- Mythos: `claude-mythos-5`, `claude-mythos-5-1`, `claude-mythos-5-2`, `claude-mythos-preview`
- Opus: `claude-opus-5`, `claude-opus-5-5`, `claude-opus-5-6`
- Sonnet: `claude-sonnet-5`, `claude-sonnet-5-5`, `claude-sonnet-5-6`
- Haiku: `claude-haiku-5-5`